Admins in a Claude Enterprise organization who want to see spend broken out by cost code gained a way to do so for individual pieces of work on December 11, 2026. As of that date, in beta, users could label a chat, a Claude Code session, or a Cowork task with a code such as CC-1042, and the spend for the labeled work became visible to admins by tag. Anthropic announced the feature under the title "Tags on chats and sessions are now in beta."